**Why GitHub sign-in fails after registering an OAuth app for Claude Desktop**

If users of Claude Desktop on third-party inference can't sign in to the local GitHub connector with a newly registered OAuth app, check one setting first. A missing client secret is not the cause, since Claude Desktop never asks for one and none should be created. The callback URL isn't used for a redirect either; any valid URL satisfies GitHub's required field. Registration at **Settings → Developer settings → OAuth Apps → New OAuth App** yields a **Client ID**, but sign-in works only after the admin selects **Enable Device Flow** on the app's settings page and saves.